Jorge asked the assistant in Slack to draft a reminder for a meeting on Tuesday, then realized the meeting is Wednesday. He edited his original message to fix the day and waited, unsure whether a corrected draft would follow.

Claude Tag, Claude working in a Slack workspace, does see edits. Each time a sent message is edited, Claude receives a note showing the text before and after the change. An edit never starts a new task on its own, though, so a silent fix is not a dependable way to get a correction acted on.

To be sure it is picked up, Jorge states the change in a new reply in the same thread:

```text
Correction: the meeting is Wednesday, not Tuesday. Please redo the reminder.
```

Claude is already in the thread, so it reads the reply without another mention.